The reply `isn't available in this environment` in the Claude Desktop Code tab comes from certain built-in commands, `/ide` being one, that open an interactive panel when used in a terminal. Running them from the standalone Claude Code CLI is one way around it, and editing settings files directly handles permission rules and configuration. Another command of this group still does something in Desktop: **Settings > Code** or **Settings > Claude Code** opens when you run `/config`.